What did Claude send to the code execution tool? A developer using the Anthropic Go SDK can answer that from the Messages API response itself. The call appears as a content block that has the tool's name in its `Name` field and makes the raw JSON input available through `JSON.Input.Raw()`. Its type is `anthropic.ServerToolUseBlock`, reached by a type switch on `block.AsAny()`.

```go
var inputs []string
for _, block := range response.Content {
    switch b := block.AsAny().(type) {
    case anthropic.ServerToolUseBlock:
        inputs = append(inputs, fmt.Sprintf("%v %s", b.Name, b.JSON.Input.Raw()))
    }
}
```